A shopper writes "waterproof boots for hiking" and the store's Claude-based tool responds with matching listings from the catalog. The words were the shopper's own, but the output is limited, so Claude Platform classifies the offering as non-promptable. Had the tool also displayed Claude's unrestricted replies with those listings, the classification would be promptable, even though the listings still appear. This product type is the retail shopping assistant.